When a guest is present in a Slack channel and Claude stops using the workspace's or organization's bundles, connections, repositories, and instructions, yet keeps following the channel's own instructions, Claude Tag is running with channel-only access. Bundles attached straight to the channel and connections set straight on the channel keep working, and a guest is able to have Claude use whichever connectors and repositories remain. The setting responsible is **How should Claude work in channels with guests**, set to **Channel only**, on a scope where the **New** Claude Tag version answers.